A wrong byte count or a wrong SHA-256 hash means your copy of Anthropic's zero data retention (ZDR) eligibility list shouldn't be used yet: fetch the entire file again. The expected values, `size_bytes` and `sha256`, arrive in the Claude API response that lists versions. The Python SDK gets the file with the beta `download` method (beta `platform-efs-attestation-2026-11-05`, sent for you) and saves it with `write_to_file`:

```python
client = anthropic.Anthropic()

page = client.beta.user_profiles.eligibility_lists.list(
    policy="efs_edc_20261119",
    limit=1,
)

for version in page.data:
    print(version.file.size_bytes, version.file.sha256)  # expected values
    file = client.beta.user_profiles.eligibility_lists.download(version.id)
    file.write_to_file("eligibility_list.csv")
```